A high school geography teacher is gathering pictures of glaciers and river deltas for next week's slides. She keeps finding candidates she isn't ready to commit to, and she needs somewhere to set them aside, review them later and clear them out once the lesson is done.

Bookmarks in the Unsplash plugin for Claude fit this job. The plugin, which the Claude marketplace lists for finding and using high-quality, free images from Unsplash, includes four bookmark tools: `add_asset_to_bookmarks`, `get_bookmarks`, `delete_asset_from_bookmarks` and `delete_bookmarks`. By their names, the first saves an item, the second retrieves what has been saved, the third removes an item, and the fourth deletes bookmarks. Presentations, such as her lesson slides, are among the uses the plugin's listing names.